**Q: I'd like my sandboxed agent to push only to my organisation's repos on our git server. Can srt express "deny, except this path"?**

Anthropic Sandbox Runtime (srt) can, through its network request rules. An entry in a list such as `denyWrite` is either a plain string or an object with `path`, `unless` for exceptions, and `reason`. The srt README's example uses both forms:

```json
{
  "network": {
    "allowedDomains": [],
    "deniedDomains": [],
    "tlsTerminate": {},
    "allowRead": ["docs.example.com"],
    "allowWrite": ["git.example.com"],
    "denyWrite": [
      "git.example.com/admin",
      {
        "path": "git.example.com/**/git-receive-pack",
        "unless": ["git.example.com/my-org"],
        "reason": "Push to my-org only"
      }
    ]
  }
}
```

The string denies writes under `/admin`, and the object blocks pushes outside `my-org`. The experimental `"tlsTerminate": {}` setting lets srt see the decrypted HTTPS requests.